After finishing the last line of his TypeScript weather server, Marek pointed Claude for Desktop at the project and restarted the app. Nothing connected. He reread his code twice and found no mistakes, but the project had no `build/index.js` file yet.

The TypeScript weather server from the Model Context Protocol (MCP) tutorial has to be built before a host, the application that launches and uses the server, can connect to it. The step is one command:

```bash
npm run build
```

It matters because the host starts the built file with `node`. For Claude for Desktop, the launch amounts to:

```bash
node /ABSOLUTE/PATH/TO/PARENT/FOLDER/weather/build/index.js
```

Marek runs the build, makes sure that Claude for Desktop's configuration uses the absolute path to `build/index.js`, and restarts the app.